**Q: I keep seeing "Transports WG" mentioned in Model Context Protocol discussions. What does that group actually do?**

The Transports Working Group is the Model Context Protocol (MCP) group that evolves transport bindings, along with the parts of protocol architecture that sit right next to them. A binding covers things like how messages are framed and delivered and how a connection's lifecycle works. The group's stated aim is that MCP implementations stay interoperable, scalable, reliable, and easy to operate, and that goal applies to local deployments as well as remote ones. Formally it is a Working Group, which is why people shorten the name to Transports WG.